**`--ablation none`**

Passing `--ablation none` to Claude Code's `claude plugin eval` makes every case run only its with-arm, the runs with the plugin loaded. No `W/OUT` score or `Δ` (the with-plugin score minus the no-plugin score) is produced, and the cost is halved. This suits times when the comparison isn't needed, such as while iterating on graders. No graders are excluded from scoring in this mode, so the same suite can show a different absolute score than it does in a two-arm run.

```bash
claude plugin eval . --ablation none
```